**Local scheduled task (Claude Code Desktop)**

A local scheduled task in Claude Code Desktop runs Claude on the user's own machine, with direct access to their files and tools. No session needs to be open for it, and it persists across restarts. Its limit is availability: it fires only while the Desktop app is open and the computer is awake. A Claude Code cloud scheduled task differs here, since it runs with the computer switched off and can also be started by API calls or GitHub events.